# Glossary: why a thinking block may not reach the model

On the Claude API, a client replays earlier `thinking` blocks with each turn. With the preserved-thinking beta header on, dropped blocks are reported in `input_transformations` as `{"type": "thinking_dropped", "reason": ..., "path": ...}`.

**`prefix_binding_mismatch`.** The conversation before the block was edited. The `prefix_mismatch_behavior` setting decides the outcome. On Claude Haiku 5.5 (observed 2026-10-14) and Claude Fable 5.2 (observed 2026-11-25 on the Claude API), `"drop_block"` dropped the blocks with this reason and `"error"` returned a 400.

**`model_binding_mismatch`.** The model now answering cannot read the producing model's blocks. Direction matters: Claude Sonnet 5.5 reads Claude Haiku 5.5's blocks, yet a turn routed from Claude Sonnet 5.5 to Claude Haiku 5.5 loses the Sonnet blocks under this reason and still returns 200.

**`organization_binding_mismatch`.** The block came from an account that is neither yours nor linked to yours. This is the reason reported for Claude Haiku 5.5, Claude Fable 5.2 and Claude Mythos 5.2 blocks, on the Claude API and, where offered, Google Cloud Vertex AI. Claude Haiku 5.5 carries the rule over from Claude Sonnet 5.5. Blocks from Claude Opus 5.6 and Claude Sonnet 5.6 are account-bound as well, though that has not yet been observed directly.

**Account standing.** Separately, the API can leave out another account's block when that account is no longer in good standing. The request succeeds, and the answer is written without that reasoning. The rule covers requests to Claude Fable and Claude Mythos models, Claude Opus 5, Claude Opus 5.5, Claude Opus 5.6, Claude Sonnet 5.5, Claude Sonnet 5.6 and Claude Haiku 5.5. It concerns the block's origin, so repairing history edits does not change it.